Last spring, a tax-season rush led an accounting-software team to scale Claude's link to its invoice server up to three pods on Kubernetes. Now the team wants a new deployment with a different certificate setup beside it, and even one extra pod would make four.

An MCP tunnel in Claude Enterprise can refuse a tunnel client, meaning a pod or a host, when all installs together total more than three. A certificate option change runs a second install next to the first, so the team has to make room beforehand.

On Helm, when three clients already run, lower one install's `gateway.replicaCount` and apply that change first. Only then add the second install. Here, the team lowers its existing install from three to two, applies it, and gives the second install a `gateway.replicaCount` of `1`.